Platform engineer Leila has attached to a Claude Code background session where Claude is periodically checking a database migration at its own pace. She needs her terminal for other work but doesn't want to interrupt the checks.

With Claude idle and the prompt empty, she presses `Ctrl+C` twice. That detaches her from the background session. The self-paced loop (a `/loop` started without an interval, where Claude chooses each delay) keeps running, and the iteration it was waiting for starts on schedule. Detaching with `Ctrl+C` without stopping the loop requires Claude Code v2.1.295 or later.

Later, when the migration is done and she attaches again, she wants the loop gone. For that she presses `Esc` before detaching, since `Ctrl+C` doesn't stop a self-paced loop in an attached background session.